Estimating cost from the length of the reasoning text shown in a Claude API response measures the wrong thing when that text is condensed. Output tokens reflect the complete reasoning. The condensed version preserves the main ideas, comes from a separate model, and isn't passed to the model that reasoned. This is how the `thinking` field of a thinking block behaves when `display` is `"summarized"`.